**Q: Plan: fetch Anthropic's ZDR eligibility list every time a customer signs up, using our Amazon Bedrock setup. Sound right?**

Two parts of that plan need changing. Download the zero data retention (ZDR) eligibility list once for each published version, not once for each customer, and reuse that file for all your checks. Also, the list requests work only on the Claude API. A company on a cloud platform such as Amazon Bedrock sends them from its organization on the Claude API.

If you can't use the API, your Anthropic account team can send you the list as a file. Ask them for the version's ID too (it starts with `elst_`), because you need that ID when you mark a matched customer as eligible.